**Why a static credential disables federation**

If a step supplies `anthropic_api_key` or `claude_code_oauth_token` together with federation settings, the static credential wins and Workload Identity Federation is skipped, so the two must not be combined. A federated step in the Claude Code Base Action (`anthropics/claude-code-base-action`) therefore omits both. The README's example identifies the federation rule with an ID beginning `fdrl_`, the organization with a UUID, and the service account with an ID beginning `svac_`. Those values go into `anthropic_federation_rule_id`, `anthropic_organization_id` and `anthropic_service_account_id`.